**How a LlamaIndex agent reached 28 in two tool calls**

Asked to work out 20+(2*4) step by step, the agent in the Claude Cookbook's March 2024 LlamaIndex notebook for Python, set up with Claude Opus 5.5, used its calculator tools in order. It sent 2 and 4 to `multiply` and got back 8. It then sent 20 and 8 to `add` and got back 28, after which it answered with no further tool use. Each round stated a Thought, named a tool as the Action, supplied the tool's keyword arguments as the Action Input and received an Observation. Repeating those steps until an Answer is possible is how a ReAct agent operates.